A ski resort's guest assistant needs lift wait times and trail status, and those lookups already live as tools on a remote MCP server. The developer has started writing a relay service that would hold the connection open, forward each call from Claude and pass the answers back.

That relay is unnecessary. The Claude Messages API has the MCP connector, a beta feature in which Anthropic makes the connection to the remote MCP server on the server side. Claude then calls the tools hosted there directly.

To switch it on in Python, send the request through `client.beta.messages.create(...)` with `betas=["mcp-client-2025-11-20"]`. The same request describes the server in `mcp_servers` and names it in an `mcp_toolset` entry inside `tools`. Both parameters are required together.